A real-estate listing writer calls the Claude Messages API and traces only from inside the application, using the Anthropic SDK's OpenTelemetry support. The developer wants a weekly token total from those traces.

For SDK spans, the span to count is `anthropic.messages.create` with the kind `CLIENT`, and only for requests that have no API spans. She sums `gen_ai.usage.input_tokens` and `gen_ai.usage.output_tokens` on those spans.

One addition applies when the API compacts a request's context. In that case she also adds the same span's `anthropic.usage.compaction.input_tokens` and `anthropic.usage.compaction.output_tokens`.

If she later sets up API tracing as well, requests that have API spans must be counted from `anthropic.model_request`, `anthropic.compaction`, and `anthropic.session.outcome_evaluation` instead. Their client spans then drop out of the sum, since a request's tokens can be on several of its spans.